**Glaze chemistry first, small talk later**

To save money, a pottery studio's chat assistant starts each conversation at `high` effort for glaze questions and drops to `low` once the customer asks about opening hours. Reasoning is off throughout. The drop produces a 400 from the Claude API:

```text
messages.N: output_config.effort 'low' differs from the 'high' in effect before it; effort cannot change when thinking is disabled on this model. Use effort 'high', or enable thinking.
```

The studio uses one of the Claude models that limit effort while thinking is off. On these models, changing effort mid-conversation with thinking off is rejected, and the `messages.N` position points to the message that set the new level. The developer has two options. She can keep thinking off and hold one level, `high` or below. To vary effort between turns, she can omit `thinking` or send `thinking: {"type": "adaptive"}`. The `"enabled"` type is rejected on these models.